**Q: Where's the detailed documentation for each step of the scientific-problem-selection skill?**

A: It sits in the skill's `references/` folder, within the Bio-Research plugin in Anthropic's knowledge-work-plugins GitHub repository. Each of the nine component skills has one file:

- `01-intuition-pumps.md` is about generating research ideas.
- `02-risk-assessment.md` covers risk identification.
- `03-optimization-function.md` deals with success metrics.
- `04-parameter-strategy.md` addresses parameter fixation.
- `05-decision-tree.md` explains decision tree navigation.
- `06-adversity-planning.md` covers adversity response.
- `07-problem-inversion.md` holds problem inversion strategies.
- `08-integration-synthesis.md` treats integration and synthesis.
- `09-meta-framework.md` describes the complete workflow.